Three steps turn a Pydantic class into a schema-following request to `claude-opus-5-6` from Python. First, create the Anthropic SDK client. Second, define the response shape as a class that extends `BaseModel`. Third, hand the class itself to the call as `output_format`, next to the model name, token limit and messages. The method that sends this structured outputs request is `client.messages.parse`.

```python
from pydantic import BaseModel

client = Anthropic()


class Payload(BaseModel):
    message: str


class APIResponse(BaseModel):
    status: str
    data: Payload


response = client.messages.parse(
    model="claude-opus-5-6",
    max_tokens=1024,
    output_format=APIResponse,
    messages=[
        {
            "role": "user",
            "content": "Write an API response: the profile was updated.",
        }
    ],
)
```